**Design note: why a consent dialog is not the whole defense**

*Scope.* This note is for a team building a Model Context Protocol (MCP) client with one-click installation of local MCP servers. The design follows SEP-1024, the Final Standards Track proposal created on 2025-07-22, which makes a consent dialog mandatory before the client executes any command to install or configure a local server.

*What remains after the dialog ships.* SEP-1024 names three residual risks:

1. **User override.** People may approve a malicious command despite the warning in front of them.
2. **Sophisticated obfuscation.** A skilled attacker may craft a command that passes for a legitimate one.
3. **Implementation gaps.** The client itself may implement the controls incorrectly.

*How the proposal addresses them.* It lists three mitigations. The first is clear warning language in the consent dialog. The second is a recommendation for additional security layers, with sandboxing and signatures given as examples. The third is ongoing security research and community awareness. The dialog is a requirement, while sandboxing and signatures are recommended on top of it, since consent alone leaves override and obfuscation open.

*What the team has to work out itself.* The reference implementation entry of SEP-1024 reads N/A, so the proposal offers no sample client to copy. The dialog has to be built from the stated requirements: the full command without truncation, all arguments and parameters, a danger warning, an affirmative approval action, a cancel option, and no installation when consent is denied or absent.

*Authority.* SEP-1024 records the design as it was accepted, and the current MCP specification governs today's requirements.